Sixteen extra conversations stood between making a change and keeping it in one recorded support-desk run. They were four further reps of t01 and t10 on both the baseline and v1, suggested when the post-change check-in left the choice of keeping, fixing or reverting open. The person accepted the suggestion, then kept `diagnostics` as a tool on its branch and began none of the worklist's three remaining items. The record is the as-tool example run in anthropics/single-agent-loop-kit.